The head of security at an architecture firm is preparing a short briefing. Staff will soon have an assistant that runs code and edits files for them, and the partners want to know whether her team can see and govern that activity from one place.

According to Anthropic, the unified Claude experience for Claude Enterprise, which brought Claude chat and Claude Cowork together on October 23, 2026, gives an organization's security team central visibility and controls over agentic work. The reason Anthropic gives is that this work runs in one environment that Anthropic manages, in cloud sessions. For the technical detail her briefing needs, the security best practices guide on the Anthropic Trust Center covers the full architecture.